**CLAUDE.md as a customization method for Claude Agent SDK agents**

CLAUDE.md is a file that gives Claude project context and instructions, and it is one way to customize a Claude Agent SDK agent. It has three properties worth knowing: it persists across all sessions in a project, it is shared with the team through git, and the SDK discovers it automatically with no code changes. The exception is an empty `settingSources` array in the options. In that case the SDK does not load CLAUDE.md.